A newly appointed Admin at a language-tutoring company, Tomás, is looking through the settings of his Claude Console organization and comes across a feedback switch. He is unsure what kind of feedback it means and who receives it. He guesses it might be comments that come to him from his tutors.

The switch covers something specific. In Claude Console, the user feedback that an Admin manages is the thumbs up / thumbs down feedback that members of the organization submit, and its recipient is Anthropic. Changing the setting therefore determines whether Tomás's colleagues are able to send those ratings to Anthropic.

Knowing this, he can make his choice on the Data retention page (platform.claude.com/settings/privacy). The switch is under Usage data and feedback, where he toggles it on or off for the organization.